**Q: How does the product-legal cold-start interview know whether to start, resume or skip?**

It reads the state of its config file, `~/.claude/plugins/config/claude-for-legal/product-legal/CLAUDE.md`. The `cold-start-interview` skill in anthropics/claude-for-legal gives Claude four cases:

- If the file does not exist, Claude starts the interview.
- If it contains `<!-- SETUP PAUSED AT: -->`, Claude greets the user and offers to resume from that section.
- If it has `[PLACEHOLDER]` markers but no pause comment, the template was never completed, so Claude offers to start fresh or resume where the placeholders begin.
- If it is populated, with no placeholders and no pause comment, the plugin is already configured and Claude skips the interview unless `--redo` is given.